Getting the use case red lines right is where users of Anthropic's AI Governance plugin (`ai-governance-legal`, in the claude-for-legal repository) should put their effort during the setup interview, according to the plugin's README, since the red lines drive everything. The reason is a limit on one of the plugin's workflows: the quality of the team's use case registry caps the quality of any classification made against it. The workflow that depends on the registry in this way is use case triage, run as `/ai-governance-legal:use-case-triage`.